**Letting Claude run the shortcuts you wrote**

Bashir, a backend developer, had written several slash commands, the shortcuts typed with a leading `/`. Midway through a long job he would interrupt to type one himself, since he was the only one who could trigger them. He was also trying to trace a problem in debug output that was awkward to follow.

Claude Code 1.0.123 (September 23, 2025) helped on both counts. It added the SlashCommand tool, which enables Claude to invoke the user's slash commands. Bashir no longer had to be the one typing them.

The release also moved `--debug` logging to a file, to make tailing and filtering easy. After starting Claude Code with `--debug`, Bashir could follow that log file as it grew and filter it for the lines he needed.